**Q: Upstream weather API fails. What does the Ruby MCP example tool send back?**

It sends an error result. In the example weather server built with the Model Context Protocol (MCP) Ruby SDK, a tool returns `error_response` with a message whenever a request to the weather service fails. The `get_forecast` tool does it like this:

```ruby
forecast_data = make_nws_request(forecast_url)
return error_response("Unable to fetch detailed forecast.") unless forecast_data.is_a?(Hash)
```

The client receives this as a tool result marked as an error, which lets the model see what went wrong. An empty answer is not always treated as a failure, though: when the `get_alerts` tool finds no active alerts for a state, it returns an empty list as a normal result.